# How to open GitHub to Claude Code cloud sessions and Code Review

Claude Code cloud sessions that run in Anthropic-hosted environments, along with Claude Code's Code Review, connect to repositories from Anthropic-managed infrastructure. An IP restriction or firewall in front of your repositories therefore has to admit Anthropic's outbound IP addresses. The steps differ by GitHub product.

## GitHub Enterprise Cloud with IP restrictions

1. Turn on IP allow list inheritance for installed GitHub Apps in the organization's security settings.
2. Add an allow list entry for Anthropic's outbound IP addresses.

Complete both steps. The Claude GitHub App makes two kinds of request: some as an installation and some on your users' behalf. Inheritance applies to the first kind alone, so the explicit entry is what admits the second.

## GitHub Enterprise Server behind a firewall

GitHub Enterprise Server (GHES) is the self-hosted edition of GitHub. To connect an instance that sits behind a firewall:

1. Allowlist Anthropic's outbound IP addresses, which lets Anthropic infrastructure reach the GHES host to clone repositories and post review comments.
2. Leave those addresses on the allowlist if you also run sessions in a self-hosted environment.

The second step is easy to overlook. Moving sessions to a self-hosted environment doesn't move everything: Code Review still connects from Anthropic's side, and so do hosted pre-session flows such as the repository picker. Both depend on those addresses remaining allowed.